`parentSettingsBehavior` in Claude Code's own managed settings matters when a Claude for Government agency deploys those settings to devices and the organization's Claude Code settings do not reach Code sessions: it decides whether Claude Desktop's managed-policy restrictions, the sandbox included, still apply. Where the organization's settings do reach Code sessions, Claude Code uses them in place of the managed settings' policy, such as hooks and permission rules, apart from keys read from every admin source, and Claude Desktop's restrictions also apply unless the organization's settings override them.